An HR generalist searching for the vacation rules keeps getting chat messages mixed in with the written policy. Some days he wants only the wiki and the shared drive; other days he wants only the chat discussion.

The Glean search endpoint used by the enterprise-search skill in Anthropic's anthropics/claude-tag-plugins repository, `POST /rest/api/v1/search`, has two similarly named fields for this inside `requestOptions`. A datasource is the source app that a document comes from, written as a lowercase name.

`datasourceFilter` is a string and restricts results to one app:

```json
{"query": "vacation policy",
 "requestOptions": {"facetBucketSize": 10, "datasourceFilter": "slack"}}
```

`datasourcesFilter`, with the plural "datasources", is an array of strings and restricts results to several apps:

```json
{"query": "vacation policy",
 "requestOptions": {"facetBucketSize": 10, "datasourcesFilter": ["confluence", "gdrive"]}}
```

The second request keeps him to Atlassian Confluence and Google Drive.